Take the ID `claude_proj_01KGp4eZNug9ri4kE35RSppq` from a row of a Usage and Cost Analytics API report grouped by project (beta, Claude Enterprise only). Nothing in that row says what the project is called. The prefix tells you where to ask: an ID that starts with `claude_proj_` is looked up in the Claude Enterprise Analytics API through Get Chat Project Usage. Reuse the report's Analytics API key for the call, and be ready for a project that comes back unnamed.